**Once everyone at Cyera had Claude, what did the company turn to next?**

Enablement and strategic projects. With access solved, attention at the cybersecurity company shifted to what teams did with the tools, according to Anthropic's Cyera case study. VP of AI Steve Klementowski gave the reason: "Learning these tools requires time in them, so we have to invest in enablement." He also described where Cyera's focus stood at the time: "Now we're focusing on the most strategic projects that we can take on, and how we can help level up our teams." Cyera had reached 88% weekly active usage of Claude across roughly 1,500 employees.